Noor, a backend developer at a bike rental company, has chosen her agent's tools and drafted its prompt, but the tools have nothing to read. She has started typing sample records into a blank file and is guessing at the field names. She is in the Freeform breakout, the build-your-own exercise in Anthropic's agent-sdk-workshop repository, which supplies no mock data the way the other breakouts do.

In Freeform, each tool category (a group of tools, such as `knowledge` or `support`) expects JSON files of a particular shape. Writing her own is allowed, provided the files follow those shapes. The fastest path is to use `cp` to copy the data directory from a breakout that is close to her use case, then edit it.

Noor copies the nearest match, replaces its records with rental examples, and runs `./workshop breakout freeform` from the repo root.